**Q: My Claude Code plugin only logs `tool.check` verdicts. Will sec-default evaluate everything twice because of it?**

It will not. The sec-default mod's `tool.check` hook first runs the chain as it is, and the answer passes if no link that may hold a person's plugin rewrote the verdict. A rewrite is a more permissive decision, or the same decision under another reason, rule or hook. A tightening is no rewrite, so a plugin that only listens or only tightens adds no run. The mod reads this off `next.trace`, measuring a link that never called `next` against a deny. A `prepend` entry beneath sec-default counts as well as a `user` one, because the engine lists neighbouring plugins that share a worker as one batch under the first member's tier.